**Timeline of three Kubernetes Secrets and two Argo CD settings in an MCP tunnel ID repair**

This timeline follows a Helm install of a Claude Enterprise MCP tunnel, deployed with Argo CD, whose `tunnel.id` was wrong. Research preview tunnels qualify only on release 3.0.0 or later. An install with another name uses that name in place of `mcp-tunnel`.

**Before the edit.** Automated sync is turned off first, because it deploys each edit immediately. The value of `setup.skip` is recorded and then set to `false`.

**While getting credentials.** If the install's connect token isn't on the correct tunnel's page, an Owner supplies one there. The operator records the old Secret's name from `tunnel.connectTokenSecret` and stores the new token in a new Secret:

```bash
(
  printf 'Connect token: '; read -rs TOKEN; echo
  [ -n "$TOKEN" ] && printf %s "$TOKEN" |
    kubectl -n mcp-tunnel create secret generic "tunnel-connect-$(date +%Y%m%d%H%M)" \
      --from-file=connect-token=/dev/stdin
)
```

**Cleanup step 1.** Any `tunnel-setup` Secret is deleted, alongside the revocation of the setup tokens obtained for the correct tunnel.

**Cleanup step 4.** The Secret whose name was recorded is now deleted. A repair that stored no new connect token, such as one where only the domain was wrong, leaves the existing connect token Secret alone.

**Never.** The `mcp-tunnel` Secret isn't deleted. It must survive the cleanup.

**Cleanup step 5.** `setup.skip` gets its recorded value back and automated sync is restored, which ends the repair.